**Showing a coding assistant the code and its past**

Mei is building an editor plug-in. Whenever she asks a model why a function looks odd, she first copies in the file and then a list of recent commits. She would like her users to be spared that ritual.

The two things she copies are exactly the examples that the Model Context Protocol (MCP) gives for Resources. In the MCP specification version 2026-07-28, file contents and git history illustrate Resources, the application-controlled server primitive. Primitives are the building blocks that servers provide, and Resources are contextual data attached and managed by the client.

Mei's design follows from that. An MCP server offers the file contents and the git history as Resources, and her plug-in, acting as the client, attaches them as context. Writing to a file is a separate matter: file writing is an example of Tools, which are model-controlled.